An animation studio has artists on Macs, accountants on Windows PCs, and pipeline engineers on Linux workstations. Keiko is writing one deployment script that must drop the studio's add-on for Claude Desktop on 3P into the right place on all three, and she needs the exact destinations.

The destination is the organization plugins directory, the system-wide folder that Claude Desktop loads plugins from. Its path depends on the platform:

| Platform | Path |
| - | - |
| macOS | `/Library/Application Support/Claude/org-plugins/` |
| Windows | `C:\Program Files\Claude\org-plugins\` |
| Linux | `/etc/claude-desktop/org-plugins/` |

The Linux path applies to Claude Desktop 18.35363.0 or later, so Keiko checks the version on the engineers' workstations first. Her script creates the directory so that only administrators can change it, then copies each plugin's folder inside.